**`desktop_extension_blocklisted` and `desktop_extension_unblocked`**

`desktop_extension_blocklisted` is the Claude Compliance API activity type for a desktop extension being added to the global blocklist. Its counterpart, `desktop_extension_unblocked`, covers a desktop extension being removed from that same global blocklist. Both come back from `GET /v1/compliance/activities`, and both carry an `extension_id` string that contains the DXT extension ID of the extension that was blocked or unblocked.